**I assumed the Claude SDK maps click positions to my real monitor resolution. Are the coordinates my computer use driver gets already in screen pixels?**

They are screenshot pixels, and the SDK does no mapping. With the beta computer toolset (`BetaAbstractComputerToolset20260801`) in the Python and TypeScript SDKs, any point that Claude sends is a pixel position in the screenshots your driver returns. That covers every `coordinate`, every `start_coordinate`, and both corners of the `region` in a `zoom` call. The SDK forwards those values to your tool methods exactly as received. If you return screenshots at the display's own size, the numbers match display pixels. If you shrink the screenshots, translating each point to the display is your driver's job.